**Keeping MCP servers in a project file, and why the file may not load**

To define Model Context Protocol (MCP) servers outside application code, a Claude Agent SDK project can hold them in a JSON file at its root. Calls to `query()` with default options pick the file up, because the `project` setting source is on by default. An explicit `settingSources` value that leaves out `"project"` stops it from loading. The file is named `.mcp.json`, and a version that adds a filesystem server for a local directory looks like this:

```json
{"mcpServers": {"filesystem": {"command": "npx", "args": ["-y", "@modelcontextprotocol/server-filesystem", "/Users/me/projects"]}}}
```